**Cheap cache reads and the compaction trigger**

*Is a cached token the same fraction of the input price on every Claude model? I reused our old cost spreadsheet for Claude Fable 5.1, and it tells me to compact at the same point as before.*

No, the cache read price differs from model to model, so update the spreadsheet. For Claude Fable 5.1 on the Claude API, tokens read from the prompt cache cost $0.25 USD per million, which is 2.5 percent of that model's input price.

That number affects when compaction (shrinking the conversation history) pays off. Compacting early to cut spend can be the wrong trade between cost and intelligence on Claude Fable 5.1. Run your workload with later compaction points and compare the results before settling on a trigger.